**I see two design-related flags in our settings response. Aren't they duplicates?**

They cover different things. In the Compliance API's effective organization settings (GET `/v1/compliance/organizations/{organization_id}/settings`), the boolean `claude_design_enabled` reports whether members can access the projects they have in standalone Claude Design. Its admin label is "Enable for your organization", for Claude Design.

Designs that are artifacts fall under `artifact_type_design_enabled`. That boolean reports whether members can create artifacts of Anthropic's built-in Design type, and admins see it as "Design" under "Artifact types". Use the first flag for questions about the standalone product and the second for questions about Design artifacts.